On-disk state is how an eval hill-climbing loop for a Claude-powered app survives interruption and shows its history, since the loop runs many rounds and possibly several sessions. The state need not use the default `.claude/hillclimb/<flow>/` layout. A results directory and file layout from an earlier eval are kept. The condition is that every run yields, per case, the full transcript, `model`, `usage` and the grade dict, all from the same model call.